Marcus runs operations tooling for a regional bakery chain. His Zoom chat bot looks up delivery schedules, and the lookup is slow, so the incoming request stays open the whole time. He wants to acknowledge the request without waiting for the work.

The Zoom plugin for Claude, in its Team Chat samples reference, sums up the pattern as "Respond immediately, process async". The handler sends the 200 response first. It then starts the processing function without `await`, and a `.catch` logs any failure:

```javascript
app.post('/webhook', (req, res) => {
  // Respond immediately
  res.status(200).json({ success: true });

  // Process asynchronously
  processWebhookAsync(req.body).catch(error => {
    console.error('Async processing error:', error);
  });
});
```

The reference marks the synchronous alternative as one that may time out. Marcus would move his schedule lookup inside `processWebhookAsync`, where errors reach the log even though the response has already gone out.